**What comes back after pausing a deployment**

Code that pauses a deployment in Claude Managed Agents (beta) receives the deployment record in reply, with HTTP status 200. A deployment here is a configured instance of an agent, and the JSON describes it with fields such as `id`, `status` and `paused_reason`. The type of this response body is `BetaManagedAgentsDeployment`, and the Claude API call that returns it is Pause Deployment, `POST /v1/deployments/{deployment_id}/pause`.